**Version uploaded yesterday, promotion fails today**

*Already stored. Just want members to get it. `POST /v1/organizations/plugins/{plugin_id}` returns 400 `cmek_key_disabled`. Plugins API, Claude Enterprise.*

That request changes the served version, meaning the version of the plugin that members are given, and the change depends on your organization's customer-managed encryption key. The code you received says that the key is unavailable. Until it is back, a served-version change returns `400` with `cmek_key_disabled` or `cmek_key_network_blocked`, and it can also return `503`.

Direction makes no difference. Promoting a version and rolling back to an earlier one are both served-version changes, so both are blocked, even when the version you want was stored before the outage. Once the key is restored, repeat the request.